An authorized platform may sit between an external MCP server and downstream agents, acting as MCP host/client toward the server and presenting only explicitly approved capabilities to the agents. Credentials and server roles are not to be conflated in that arrangement. In the Claude marketplace plugin MCP Connections - Automations.app, made by Automations.app, the skill that plans it is `mcp-gateway-mapping`.